**We ship one agent to customers on several clouds. Which Claude model keeps thinking valid through compaction no matter where it's deployed?**

Choose among Claude Opus 5.5, Claude Sonnet 5.5 and Claude Haiku 5.5. They're the only models listed for compaction with preserved thinking (beta, Messages API) on all platforms: the Claude API, Amazon Bedrock, Claude Platform on AWS, Claude Models on Google Cloud (Google managed), and Microsoft Foundry hosted on Anthropic or on Azure. With this feature, thinking in turns kept after an API-written summary can stay valid when its conditions are met.

Two others each miss by one platform. Claude Fable 5.1 is absent from Foundry hosted on Azure, and Claude Sonnet 5.6 is absent from Amazon Bedrock.